**Cutting down the boilerplate when tracking a Claude conversation on Bedrock**

*Q: I'm writing a Python chat loop for Claude on Amazon Bedrock, and I'm tired of typing out nested dictionaries every time someone says something. Is there a neater way to manage the history?*

Write two small helper functions, one per role. Because Amazon Bedrock and Claude store no messages, your code keeps the conversation list, and these helpers append correctly shaped entries to it:

```python
def add_user_message(messages, text):
    user_message = {
        "role": "user",
        "content": [
            {"text": text}
        ]
    }
    messages.append(user_message)

def add_assistant_message(messages, text):
    assistant_message = {
        "role": "assistant",
        "content": [
            {"text": text}
        ]
    }
    messages.append(assistant_message)
```

The functions differ only in the `role` value. Call `add_user_message` for what the person types and `add_assistant_message` for each reply that Claude returns.